Moving a prompt from Claude Opus 4.6 to Claude Opus 4.7 leaves the $5 per million input price unchanged, but the same text becomes approximately 30 percent more tokens. Claude 4.7 and later models have a newer tokenizer, as does Claude Mythos Preview (`claude-mythos-preview`). Language and content type also influence the count, so the percentage is only an approximation. The Claude API feature that gives the number for a request is Token counting, called with the ID of the model in question.